Code Mode, the experimental Claude Code feature in which Claude combines related tool calls into one piece of JavaScript, takes three steps to start in terminal sessions on Amazon Bedrock, Google Cloud's Agent Platform, Microsoft Foundry, or Claude Platform on AWS. Anthropic's November 23, 2026 changelog lists them in order: update Claude Code to version 2.1.331 or later, check the requirements, and launch Claude Code with Code Mode on.

```
CLAUDE_CODE_EXPERIMENTAL_CODE_MODE=1 claude
```